**Q: I'm new to the Claude marketplace and came across something called Enrichr MCP Server. What is it, and who made it?**

Enrichr MCP Server is a plugin listed in the Claude marketplace and made by Tianqi Tang. It is a Model Context Protocol (MCP) server that provides gene set enrichment analysis using the Enrichr API. The listing sums it up as "Gene set enrichment analysis using Enrichr API with multi-library support". That multi-library support means the server is not tied to one Enrichr gene set library: it supports all available Enrichr libraries and can query several simultaneously. The results it returns are meant for LLM (large language model) tools to interpret.